**Why trimming exactly to the limit is the costly way**

With a limit of 20 user-turn images, trimming back to exactly 20 leaves no slack, so the next upload forces another removal. Trimming to 15 leaves room for five more. The difference matters on Claude API models with preserved thinking, such as Sonnet 5.5 and Claude Haiku 5.5, since each removal edits history and forfeits the thinking after it; slack makes that loss rarer without preventing it. Compute the removed set deterministically from the append-only history. This design, reserved for unavoidable limits, is a client-side cap with headroom.